**One set of WIF resources, many spellings: an SDK phrasebook for the Claude Admin API**

Three kinds of Workload Identity Federation (WIF) resources can be managed from code: service accounts, federation issuers and federation rules. Over HTTP they all sit below `https://api.anthropic.com/v1/organizations/`. Each Claude SDK exposes them with the casing and call style of its own language, which matters when a script is ported.

Python uses attribute paths:

- `client.organization.service_accounts`
- `client.organization.federation.issuers`
- `client.organization.federation.rules`

The service-account accessor varies the most:

| Language | Service accounts |
| --- | --- |
| TypeScript | `client.organization.serviceAccounts` |
| C#, Go | `client.Organization.ServiceAccounts` |
| Java | `client.organization().serviceAccounts()` |
| PHP | `$client->organization->serviceAccounts` |
| Rust | `client.organization().service_accounts()` |

Issuers and rules are nested one level deeper, under federation:

| Language | Issuers | Rules |
| --- | --- | --- |
| C#, Go | `client.Organization.Federation.Issuers` | `client.Organization.Federation.Rules` |
| Java, Rust | `client.organization().federation().issuers()` | `client.organization().federation().rules()` |
| PHP | `$client->organization->federation->issuers` | `$client->organization->federation->rules` |

Java and Rust share a spelling for issuers and rules but part ways on service accounts, where Java writes `serviceAccounts()` and Rust writes `service_accounts()`.

On the command line, the `ant` CLI separates the levels with colons and hyphenates the two-word name: `ant organization:service-accounts`, `ant organization:federation:issuers` and `ant organization:federation:rules`.

Whichever spelling you use, the credentials are the same. Every request carries the API version header and an OAuth access token with the `org:admin` scope. Admin API keys are not accepted by these endpoints, so `x-api-key` examples written for the rest of the Admin API do not carry over.